Sim Francisco, a simulated San Francisco population that won second place at the Claude Opus 4.8 Build Day hackathon, was built by Tanmayi Priya Dasari and Tejas Prabhune. As of June 2026, both were electrical engineering and computer science majors at UC Berkeley, and they had met through the Machine Learning club on campus. For Prabhune, the project doubles as a test for the post-training company he is building, where he is working out whether simulated personas can stay consistent enough to train models on long-horizon tasks.